**One of our regions went to `suspended` under `storage.status`. I figured that's just another way of saying our bucket flunked verification. Is it?**

It's a different situation. In the Claude API's beta Get Google-Managed Project Data Controls response, a storage region status of `suspended` means Anthropic has withdrawn or paused its approval of customer-owned storage for the Google Cloud project. As a result, the region does not apply the storage control for Claude on Google Cloud's Agent Platform.

A verification problem looks different: `failed` means the region stopped retrying before the bucket passed, and it comes with a `failed_checks` array. A `suspended` entry has only `type` and `effective_bucket`. The object's `updated_at` timestamp also doesn't count a region starting or stopping to read `suspended`.